**How do I pick where an agent session's tools run on Amazon Bedrock? I can't find any way to create an environment.**

Claude Managed Agents on Amazon Bedrock (beta) has no environments API, so there is no environment to create through it. You select the sandbox, the place where the agent's built-in tools execute, each time you create a session. Set the session's `environment_id` to the sandbox's Amazon Resource Name (ARN):

- To run tools in your AWS account, pass the ARN of your AgentCore Runtime or of one of its endpoints.
- To run tools on your own machine, pass the self-hosted environment ARN of your Amazon Bedrock project.

The field name varies by SDK language: `environmentId` in Java, `environmentID` in PHP, and `EnvironmentID` in C# and Go.